Which jurisdiction applies to a new hire depends on the employee's own work location, not on the company's headquarters. A remote employee's home state or country governs, and a hybrid employee's home state usually does, although the choice-of-law clause in the offer letter needs checking and might not hold up. This is the guidance of the first workflow step in `hiring-review`, the offer-letter review skill in Anthropic's employment-legal plugin (claude-for-legal on GitHub).